`v2_sources.md`, titled "More sources", is a reference file of the cash-flow-snapshot skill in Anthropic's small-business plugin, kept in the GitHub repository anthropics/knowledge-work-plugins. It adds extra data inputs, which it calls legs, to the skill's existing forecast model: accounting ledgers, Shopify and Ramp. The forecasting logic stays unchanged, and the added legs only widen what the model can see. The file tells Claude to pull everything in one parallel batch, on the grounds that a forecast touching five systems serially is one the owner stops waiting for.